**Fallback: a second model for a refused turn**

Fallback, in the Resumable Messages beta (header `resumption-2026-10-08`), means that another model takes over a turn that the first model refused. Resumable Messages has its own rules for how refusals and fallback interact. One error marks a boundary between the two. A fallback credit token comes from a request made without Resumable Messages, so a request that carries a fallback credit token and no resumption token returns a 400 error with the code `resumption_token_required`. The fix is to send that retry without `resumption` as well.